When a Claude Code runner pool key, agent proxy key, runner token or session token gets revoked, the event appears in the activity feed of the Claude Compliance API. Readers of that feed learn that the revocation happened, but they never see the key or token, because the credential is not written into the record. In responses from `GET /v1/compliance/activities`, these events carry the type `claude_code_credential_revoked`, whose schema object is named `ClaudeCodeCredentialRevoked`.